# Troubleshooting: an MCP server does not seem to work in Claude Desktop

**Applies to:** Claude Desktop on macOS, Windows, and Linux. Claude Desktop is one Model Context Protocol (MCP) client among many, so the menu path and log folders here belong to this app. Other clients have their own.

**Symptom:** You added an MCP server, and you cannot tell whether Claude Desktop connected to it.

**Check the status.** In the chat input, click the plus icon. Look for your server under **Connectors** or **Plugins**, since it can be listed in either place.

**Work through the four first steps.** These apply to any MCP issue:

1. Check the server logs.
2. Test the server with the MCP Inspector, the interactive testing UI that connects to stdio or Streamable HTTP servers.
3. Review the configuration.
4. Verify the environment.

**Find the logs.** Claude Desktop's log folder depends on the operating system:

| Operating system | Log folder |
|---|---|
| macOS | `~/Library/Logs/Claude` |
| Windows | `%APPDATA%\Claude\logs` |
| Linux | `~/.config/Claude/logs` |

**Know what the logs hold.** The MCP logs record four kinds of information: server connection events, configuration issues, runtime errors, and message exchanges. For a server that never appears, read the connection events and configuration issues first. For a server that appears but fails during use, runtime errors and message exchanges are the more relevant entries.